**`organization_ids` lists the organizations to keep**

`organization_ids` (curl: `organization_ids[]`; java: `organizationIds`; php: `organizationIDs`; csharp: `OrganizationIds`; go: `OrganizationIDs`) lets a parent organization's key leave an organization out of a report by naming the others. It matters for reports by project in Claude Platform's Usage and Cost Analytics API (beta, header `analytics-usage-cost-2026-08-24`). Grouping by `claude_project_id` or filtering by `claude_project_ids` returns a `400` error when the request reads an organization that has no access to project tags, and listing only the organizations with access avoids reading it.